**My handler aborts whenever the Workflow tool returns a `warning`. Warnings mean the run failed, don't they?**

They don't, so that handler is too strict. In the TypeScript Agent SDK's `WorkflowOutput`, `warning` is a non-blocking heads-up. One example is your local git state having diverged from the pushed branch that a cloud session will clone. That's worth logging or showing to the user, but it doesn't block the run. The field that signals a failed start is `error`, which is set when the script fails its syntax check. If `error` is present, the run did not start, even though the status says it launched.

```typescript
// output is a WorkflowOutput
if (output.warning) console.warn(output.warning);
if (output.error) throw new Error(output.error);
```